Cache diagnostics, the Claude API feature that reports where consecutive prompts diverged, supports these models: `claude-fable-5-2`, `claude-mythos-5-2`, `claude-fable-5-1`, `claude-mythos-5-1`, `claude-fable-5`, `claude-mythos-5`, `claude-mythos-preview`, `claude-opus-5-6`, `claude-opus-5-5`, `claude-opus-5`, `claude-sonnet-5-6`, `claude-sonnet-5-5`, `claude-sonnet-5`, `claude-haiku-5-5`, `claude-haiku-4-5-20251001`, `claude-opus-4-8`, `claude-opus-4-7`, `claude-opus-4-6`, `claude-sonnet-4-6`, and `claude-opus-4-5-20251101`. A developer investigating an unexpected prompt cache miss can use the feature with any of these twenty model IDs.